A film-festival scheduler built in Ruby has Claude place screenings into time slots by calling a tool. The organizer wants a progress panel that shows the arguments appearing as Claude writes them, while the booking code needs the finished arguments as usable data.

The Anthropic Ruby SDK supplies tool input in both forms from a single stream. While the response is in progress, each `Anthropic::Streaming::InputJsonEvent` carries one fragment of the input in `partial_json`, which suits the panel. After the stream ends, the `:tool_use` blocks in `stream.accumulated_message.content` hold the same input already parsed, which suits the booking code.

On a new stream from `client.messages.stream` created with `tools:`, the two reads look like this:

```ruby
stream.each do |event|
  print(event.partial_json) if event.is_a?(Anthropic::Streaming::InputJsonEvent)
end

stream.accumulated_message.content.each do |block|
  puts block.input if block.type == :tool_use
end
```